A no-code automation builder escalates stuck workflows up a ladder of models: Claude Haiku 4.5, then Sonnet 5.6, then Fable 5.2. The developer is tired of a lookup table that swaps the guiding model at every rung.

In the Claude API's advisor tool (beta, header `advisor-tool-2026-03-01`), the executor model does the task and consults an advisor model mid-generation. Accepted advisors vary by executor, but two appear for every executor with listed pairings, from Haiku 4.5 to Mythos 5.2: Claude Mythos 5.2 (`claude-mythos-5-2`) and Claude Fable 5.2 (`claude-fable-5-2`). They are also the only advisors that a Fable 5.2 or Mythos 5.2 executor accepts; any other choice returns a `400 invalid_request_error`.

The lookup table shrinks to one Python definition, while the Messages API request's top-level `model` changes per rung:

```python
tools = [
    {
        "type": "advisor_20260301",
        "name": "advisor",
        "model": "claude-mythos-5-2",
    }
]
```